**What does polling a bucket's status buy me that Anthropic's customer-owned storage webhooks don't?**

`status.healthy`, returned by `GET /v1/organizations/external_storage/{external_storage_id}` (header `anthropic-beta: efs-2026-10-01`), still carries information in three cases where organization webhooks (beta, Claude API) might be silent:

* **The bucket failed before you added the storage events to an endpoint.** You might miss `external_storage.failed`, but the field is `false`.
* **Buckets at several organizations, yours included, start failing on the same day.** Both events and the emails might be missed, and the field is usually `false`.
* **Your default workspace's encryption key fails, and it encrypts the endpoint's name, description, or signing secret.** You might miss every event until the key works again, while the field stays up to date.